Firewall logs at a shipping company show Windows laptops making plain HTTP requests to DigiCert hosts, even at times when nobody has Claude open. Ingrid, who deploys Claude Desktop on third-party (3P), wonders whether this is expected.

It is the certificate check on Windows. Windows asks DigiCert whether the certificates that signed Claude Desktop are revoked, for example when the `.msix` package is installed. The app's Windows service also has Windows run this check, even while the app is closed.

Where she can, Ingrid should allow `ocsp.digicert.com`, `crl3.digicert.com`, and `crl4.digicert.com` over HTTP, port 80, adding them to the allowlist exported from the app's **Egress** section. If she blocks them, the app installs and runs without the revocation check, shell commands in tasks can take longer to start, and the rule should reject connections immediately.